**Q: Valid values for `model` and `color` in a plugin agent's frontmatter?**

The component schemas of the create-cowork-plugin skill, part of the cowork-plugin-management plugin in Anthropic's anthropics/knowledge-work-plugins repository, list a fixed set of values for each field. Both fields are required strings in the YAML frontmatter of an agent file at `agents/agent-name.md`. The `model` field takes one of four values: `inherit`, `sonnet`, `opus` or `haiku`. The `color` field takes one of six: `blue`, `cyan`, `green`, `yellow`, `magenta` or `red`. The sample `code-reviewer` agent pairs them like this:

```yaml
model: inherit
color: blue
```